"Analysis complete. Top 5 customers identified from 847 total records." is the kind of line that an application finds in `stdout` once Claude's code has finished and every tool call has been satisfied. In programmatic tool calling on the Claude API (tools called from code, version `code_execution_20260120` or later), `stdout` sits next to `stderr`, `return_code` and a `content` array in an object of type `code_execution_result`. That object is the `content` of the completion block, `code_execution_tool_result`.